**What do I send to lift a session's cap completely, and how does my event listener find out that it happened?**

Update the Claude Managed Agents (beta) session with a null budget. In Python:

```python
unbudgeted_session = client.beta.sessions.update(session.id, budget=None)
print(unbudgeted_session.budget)  # None
```

The equivalents are `"budget": null` in JSON, `budget: null` in TypeScript, `budget: nil` in Ruby, `Budget = null` in C#, and `--budget null` on the CLI. Your listener receives a `session.updated` event with `budget` set to `null`, and any work that the budget had paused resumes.

The removal is permanent for that session, which can't be given a new budget afterward. If you still want a ceiling, change `max_list_cost` instead.